Lowering effort after tuning a prompt carries a risk for a Claude-powered app. The best prompt was picked at the effort level in use during tuning, and no direct measurement shows how prompt and effort affect each other. Wording that performed well with rich thinking could therefore fall short once effort drops. A cost-reduction search guards against this by testing the model, the prompt and the effort setting together in a last run, the joint confirm.